Tidying up unused agents in Claude Managed Agents (beta) can permanently end a recurring job, even though nobody touched the job directly. A scheduled deployment, which creates sessions of an agent on a cron schedule, depends on that agent. If the agent gets archived, the deployment goes with it at once. If the agent gets deleted, the deployment follows later, when its next scheduled trigger finds no agent. Both cases end in the same irreversible, unmodifiable state that an explicit `client.beta.deployments.archive(id)` call produces: archived.